An older MCP server may return a result with no freshness hint at all. A client following the 2026-07-28 Model Context Protocol specification SHOULD then treat the result as immediately stale and fall back on notifications or caching heuristics of its own. A hint below zero leads to the same outcome, because the client SHOULD disregard it. In both situations the effective value is `0` for the time-to-live field, which the specification names `ttlMs`.